The `_upgraded` database, named `<database>_upgraded`, remains after you restore a database backup of self-hosted Claude Managed Agents. It still holds what clients wrote between the backup and the restore. Deleting it can't be undone, so keep it until you are sure that you don't need those records.